**Best way to see the inventory queue in TRES Finance? I noticed a FIFO queue field in GraphQL.**

That field is `assetRunningQueueFifo`, available on `FifoCostBasisQuery`. According to the tres-cost-basis skill in the TRES Finance plugin for Claude Code, it returns large JSON blobs, and the skill lists viewing raw inventory queue details among its limitations. It says queue data is best viewed in the TRES dashboard or through an exported report. The two reports it names are `COST_BASIS_STACK_PER_ACCOUNT`, which groups inventory lots by wallet, and `COST_BASIS_STACK_PER_ASSET`, which groups them by asset. Either one is requested by passing its name as `exportFormat` in the `organizationBalance` query.